**Post-Incident Review: Running Out of Certificate Slots on an MCP Tunnel**

*Scope:* a staging VM running MCP tunnels, a Claude Platform research preview, through Docker Compose with programmatic access. In this mode a setup component (the `setup` service) provisions the tunnel's credentials into a local `data/` directory.

**What happened.** The VM had `TUNNEL_ID` set to a `tnl_...` value copied from the Claude Console, so setup attached to that existing tunnel. An engineer wanted a clean slate and deleted `data/` before running setup. Two days later he prepared to do it again, and a colleague stopped him: the original CA and the one from the first wipe already occupied both certificate slots.

**Why it matters.** `setup init` is idempotent over `data/`. When the directory is intact, a repeat run picks up the stored tunnel ID and CA and never creates a second tunnel. Exactly two conditions cause a new CA to be generated and registered: an empty `data/`, or a changed `TUNNEL_ID`. At most two certificates can be active, so with both slots taken, one has to be revoked in the Console first.

**Recovery.** We revoked the unused certificate in the Console and rebuilt the directory with the right owner. The containers run as non-root UID `65532` and must be able to write to `data/`.

```bash
mkdir -p mcp-tunnel/{config,data}
cd mcp-tunnel
sudo chown 65532:65532 data
docker compose run --rm setup
```

**Follow-ups.**

1. Leave `data/` in place when repeating setup.
2. Confirm that `TUNNEL_ID` is exported before any run against an empty directory. With the variable unset and no stored tunnel ID to reuse, setup creates a tunnel instead of attaching to ours. That automatic creation belongs to programmatic access only; the manual flow always begins with a tunnel made in the Console.